**Attaching a C# dashboard to sessions other teams started**

*I'm building an internal C# tool that takes a Claude Managed Agents session ID and handles its tool calls. I never see the create request. How do I know which mode I'm dealing with?*

Look at `async_tools` in the session response. It holds `{"type": "enabled"}` when the agent can keep working while calls run, and `{"type": "disabled"}` when it waits for results. Check it whenever your code handles a session it didn't create, because async tools change how a client must answer calls.

One exception matters for C#. A self-hosted Claude Managed Agents server leaves the field out of its responses, and reading it there throws an error in the C# SDK, as it does in the Java and PHP SDKs. Don't read the field for sessions on such a server.